One hundred cells per error type is the most that the `error_summary` will name, so counting its entries can understate how many formulas are broken. The reliable figure is `total_errors`, while `locations_truncated` shows how many cells were left out. These fields arrive in JSON together with `total_formulas` and a `status` of `success` or `errors_found`, and they are the output of `recalc.py`, the recalculation script in the xlsx skill from Anthropic's anthropics/skills repository.